**How a controller release can change what a sandbox reaches**

What a self-hosted Claude Managed Agents sandbox on Kubernetes can reach may shift after an upgrade of the Agent Sandbox controller. The reason is that the `cma-sandboxes` chart supplies its own network policy and disables the one that the controller would manage. When reading the notes of a new controller release, look for network policy changes, and above all for any sign that it no longer respects `networkPolicyManagement: Unmanaged`.